"Building effective AI agents," a guide from Anthropic, sets out five best practices for agent design before it examines specific architectures. They are: start simple and scale intelligently; choose the right model for the job; practice modular design; extend capabilities with Agent Skills, which are modular packages of specialized knowledge, workflows and tool integrations; and build observable systems that explain themselves. The guide treats these as the foundational principles behind successful AI agent implementations.